The address api.xata.tech is the endpoint that one connector in the Claude marketplace connects to. That connector is called Xata, and it is the only component included in the plugin of the same name. According to its listing, the Xata plugin serves to manage Postgres branches, schemas, data, platform resources, and Xata projects through the Xata MCP server.